**The Artifact tool and other organizations' public artifacts**

The Artifact tool in Claude Code asks you before it reads a public artifact from another organization, and auto mode doesn't remove that question. Artifacts are interactive pages published from Claude Code sessions to claude.ai. In places where Claude Code can't ask you, such as `bypassPermissions` mode, the tool can't read such an artifact unless you've approved it in this conversation. These reads also work only while feature-flag fetching is on.